**Question:** Can I control which models show up in Claude Code's `/model` menu? We use Bedrock ids, if that matters.

**Answer:** You can, with the `modelPicker` setting added in Claude Code 2.1.243. It curates the `/model` picker using an ordered, labeled list of models, so you decide both the sequence and the labels. Any id spelling is accepted, including Vertex and Bedrock ids, so your Bedrock ids work.

The list can be used in two ways: it can be appended to the built-in lineup, keeping the standard entries, or it can replace the built-in lineup so that the picker shows your list instead.